**Same group, different visibility in each child organization**

With Claude Enterprise child organizations under one parent, the same group can be discoverable to members in one child and hidden from members in another. The group, its membership, and SCIM sync come from the parent organization level and are common to the children. The part that isn't shared is the group's visibility settings. Each organization holds its own, so an admin who wants a visibility change in several organizations can't get it by editing only one.